Anthropic's Excel Analysis example demonstrates a specific `description`, the `SKILL.md` frontmatter field that Claude reads when choosing an Agent Skill:

```yaml
description: Analyze Excel spreadsheets, create pivot tables, generate charts. Use when analyzing Excel files, spreadsheets, tabular data, or .xlsx files.
```

Three actions are named (analyzing spreadsheets, creating pivot tables, generating charts), followed by four trigger terms (Excel files, spreadsheets, tabular data, `.xlsx` files). `Processes data` and `Does stuff with files` contain nothing comparable, and both are too vague to use.